# Decision guide: which new Claude Code environment variable fits the problem?

Four environment variables arrived in Claude Code 2.1.316 (October 31, 2026) and 2.1.317 (November 3, 2026). Each answers one narrow need.

| Need | Variable | Added in |
|---|---|---|
| Give subagents their own fallback effort level | `CLAUDE_CODE_SUBAGENT_EFFORT` | 2.1.316 |
| Switch off the `ultrathink` keyword | `CLAUDE_CODE_DISABLE_ULTRATHINK` | 2.1.316 |
| Keep looped system cross-certificates | `CLAUDE_CODE_DISABLE_LOOPED_CROSS_CERT_DROP` | 2.1.316 |
| Reuse the enclosing session's ID and transcript | `CLAUDE_CODE_DISABLE_NESTED_SESSION_ID` | 2.1.317 |

**Subagents should not inherit the session's effort.** Pick `CLAUDE_CODE_SUBAGENT_EFFORT`. It only supplies a level when nothing else names one for the subagent.

**The word `ultrathink` should have no effect.** Pick `CLAUDE_CODE_DISABLE_ULTRATHINK`. This is relevant to VS Code users too, since 2.1.316 changed the keyword there to run its turn at `xhigh` effort, matching the terminal.

**A server depends on a private certificate authority (CA).** Pick `CLAUDE_CODE_DISABLE_LOOPED_CROSS_CERT_DROP` when that CA needs one of the system cross-certificates that certify each other in a loop. The variable keeps them.

**A self-hosted runner calls `claude -p` from inside a session.** Pick `CLAUDE_CODE_DISABLE_NESTED_SESSION_ID` and set it to `1` on the runner. The inner run then uses the outer session's ID and transcript, as it did in earlier versions.